**Q: What license is Anthropic's pK–12 AI fluency course under, and where did its framework material come from?**

The Claude Academy course "AI Fluency for pK–12 educators" is copyright 2026 Anthropic, was created in partnership with Teach For America, and is released under the CC BY-NC-SA 4.0 license. Its base content includes the AI Fluency Framework Practical Summary Document by Rick Dakan of Ringling College of Art and Design and Joseph Feller of University College Cork, along with related working documents and research notes. Anthropic provided technical and practical content, and Teach For America provided the knowledge about AI in pK–12 education.